Team or Enterprise users may still be unable to let a tool such as `outlook_send_mail` run unprompted even though an admin already permitted it in Claude's Microsoft 365 connector. One cause is timing: a setting saved before November 9, 2026 has to be saved again. Another is multiple connectors: an organization with several Microsoft 365 connectors needs the tool saved on every one. Re-saving the tool as Always allow on each connector ends the limit, except in organizations that have enabled HIPAA.